# Briefing: What `room:master` Covers in Zoom Classic OAuth

**Subject.** `room:master` is one of Zoom's classic OAuth scopes, the named permissions that are each associated with a set of Zoom APIs. The scope reference in the oauth skill of the Zoom plugin for Claude (anthropics/knowledge-work-plugins) describes it as "View and manage sub account's Zoom Rooms information".

**Rooms and settings.** Its APIs add, list and delete Zoom Rooms, and they get and update both Zoom Room settings and Zoom Room account settings. The list also has Use Zoom Room controls, Change Zoom Rooms app version, Config Zoom Room Controller Apps and Get Zoom Rooms virtual controller URL.

**Locations and devices.** Locations can be added and deleted, a room can be moved to another location, and the assigned parent location can be changed. The location structure, location profiles and location settings each have a get API and an update API. On the device side, the scope lists Zoom Room devices and creates, gets, updates and deletes device profiles.

**Digital Signage.** Content folders and library playlists can be added, updated and deleted. Content items can be updated and deleted, and the list includes Add a digital signage URL and Update E911 digital signage.

**What the list leaves out.** The scope is not a superset of `room:read:admin`, the scope for viewing all users' Zoom Rooms information. Several APIs appear under `room:read:admin` and not under `room:master`:

- Get Zoom Room sensor data
- List all Zoom Room Tags
- List released workspaces by timeout
- the calendar service and calendar resource lookups
- the Zoom Rooms background image library APIs